# How to move from research to edits with shift-tab in Claude Code

A permission mode sets what Claude Code may run without asking you, and the everyday modes are all reachable from one key combination. Shift-tab cycles through manual, accept edits, plan and auto. This walkthrough uses two of them for a single change.

**1. Check where you are.** Look at the status bar at the bottom. It always displays the current mode.

**2. Switch to plan.** Press shift-tab until the status bar shows plan, then describe the change. Plan mode researches and proposes changes without editing anything. Claude reads files freely. If auto mode is available, its classifier (the separate model that reviews actions before they run) also reviews the commands Claude uses to explore, and those it approves run with no prompt.

**3. Read the proposal.** Nothing has been edited at this point, so you can weigh the proposed changes before Claude makes them.

**4. Switch to accept edits.** Press shift-tab until that mode appears in the status bar. Claude now performs reads, file edits and common file system bash commands without asking.

**5. Review the result.** Accept edits is intended for iterating on code that you check after the fact, so examine what Claude changed once it has made the edits.

To be asked before each edit instead, cycle to manual, where only reads run without a prompt.